# Self-test with answers: tracing requests on Claude Platform on AWS

Claude Platform on AWS is operated by Anthropic and accessed through an AWS account. Try each question about AWS CloudTrail and request IDs before reading its answer.

**1. An engineer opens a Claude Console page marked No under "Through AWS gateway". Can CloudTrail record that request?**

It can't. CloudTrail can capture every request that passes through the AWS gateway, but Console requests that go straight to Anthropic lie outside its reach.

**2. With default CloudTrail settings, someone changes a webhook and then uploads a file. Which action is logged?**

Only the webhook change. Webhook operations are Management events, which are logged by default together with workspace, external key, telemetry destination, compliance, vault and rate limit increase request operations. File operations are Data events.

**3. What else counts as a Data event, and what does logging it take?**

The class also holds inference, batch, skill, model, user profile, and usage and cost report operations, plus Claude Managed Agents operations other than vaults and webhooks. These require explicit data event logging configuration, and CloudTrail charges extra for it.

**4. Data event logging is on and you want to find one inference call. Which response header do you search by?**

Use `x-amzn-requestid`. This AWS request ID is the primary one and is indexed in CloudTrail. It is also the value to use with other AWS tooling and to give AWS support.

**5. The same call needs a ticket with Anthropic support. Which ID goes in it?**

Quote `request-id`, the secondary, Anthropic-side ID. Each response includes both headers.